**Q: Going through the card-declines example in oncall-kit. I get the sense that watching the releases channel isn't enough for the timeline step. Correct?**

Correct. The timeline check, third of the ordered first checks in the fictional card-declines triage reference in anthropics/oncall-kit, compares the onset of declines with two things: the `deploys` window, tracked in #releases, and any risk-rule changes. It carries a warning drawn from the made-up web shop's history: "risk-rule pushes don't post to #releases — check the rules changelog explicitly". A responder who looked only at the releases channel could therefore miss a rule change that happened in the same window, so the rules changelog has to be opened as a separate step.